**Q: I just installed Tribe AI's Brand Voice plugin in Claude Cowork. I have some old brand decks and a few call transcripts. Which command turns them into a style guide, and what do I pass it?**

Use `/brand-voice:generate-guidelines`. It generates comprehensive brand voice guidelines that are LLM-ready, meaning they are written for a language model to use. The command accepts brand documents, conversation transcripts, a discovery report produced by `/brand-voice:discover-brand`, your own direct input, or any combination of these, so decks and transcripts can go into the same run.

Its argument is the sources themselves. The argument hint reads:

```
<sources — documents, transcripts, or description of what you have>
```

You can supply the documents and transcripts, or describe what material you have.